**Restricting who can sign in to Claude Code through a gateway**

To limit access in a self-hosted Claude apps gateway deployment, use the gateway's identity provider. An Anthropic organization ID cannot do this job, because gateway sign-in never authenticates against an Anthropic organization, which leaves `forceLoginOrgUUID` inapplicable. Administrators should also leave both login keys, `forceLoginOrgUUID` and `forceLoginMethod`, out of the settings served by the gateway. Claude Code's login settings serve here only to choose the gateway path, which is done by giving `forceLoginMethod` the value `"gateway"`:

```json
{ "forceLoginMethod": "gateway" }
```